Your customer record is the right home for the identifier that the Claude API assigns when you register an end customer. Each instance of your service should look it up in that record, and none should create a separate user profile for the same customer. The value to keep is the `id` field, prefixed `uprof_`, of the returned object whose `type` is `"user_profile"`. Next to it, the response carries `name`, `access_type`, `external_user_details` and `metadata`, along with `programs`, `enforcement_status` (for example `"unrestricted"`), `enforcement_actions`, and the timestamps `created_at` and `updated_at`.